**Is the `failed` result the only block that my abort message needs?**

*Chatty version: I stop a deploy job, write the failed result, done? Claude's last response in my `messages` called the wait tool, which I never answered.*

One more block is needed. On the Claude Messages API, when you end an async tool call early, the same message must answer any `tool_use` block in the last stored response that has no result. Your held wait call is one. The recommended answer for it is `A result arrived.`

```json
[
  {"type": "tool_result", "tool_use_id": "toolu_wait", "content": "A result arrived."},
  {"type": "tool_result", "tool_use_id": "toolu_deploy", "status": "failed",
   "content": "Job 5. This tool call was stopped before it finished. Its outcome is unknown."}
]
```

Any other unanswered `tool_use` block in that response needs a result there as well.